**Q: My impression is that Slack picked Claude because it's good at making sense of how people actually talk to each other. Is that the reason given?**

Yes, that matches what Anthropic's customer case study on Slack says. By Anthropic's account, Slack selected Claude for its capability in human-like understanding and nuanced conversation analysis. The case study ties this to the scale of Slack's data: billions of messages and files flow through the platform daily, and Anthropic says Claude models are equipped to process them. The goal it describes is turning that unstructured data into knowledge that is accessible and actionable for the people using Slack.